**Per-request or per-route? Configuring Claude API parameters around the prompt cache**

A route is one path through an application, such as a triage endpoint or a drafting endpoint. Deciding which Claude API parameters a route fixes, and which a caller may vary, determines how much of the cached prefix (tools, system, messages) survives.

**Free to vary.** `tool_choice` touches only the messages cache, as do images and message content. A route can alter `tool_choice` on each call while the cached tools and system prompt stay valid.

**Fix per route.** Top-level `thinking` and `effort` belong in route configuration. Altering either one always invalidates the messages cache, and models that render the thinking configuration before tools and system lose those caches too.

**Vary through the transcript.** When a conversation needs a new `effort` partway through, the change can travel as a system message inside `messages[]`, placed after the cached prefix, while the top-level value stays put:

```json
{"role": "system", "content": [], "output_config": {"effort": "<new effort level>"}}
```

This form is behind the beta `mid-conversation-output-config-2026-07-01` and works on these models:

- Claude Fable 5.2 and Claude Fable 5.1
- Claude Mythos 5.2 and Claude Mythos 5.1
- Claude Opus 5.6, Claude Opus 5.5 and Claude Opus 5
- Claude Sonnet 5.6 and Claude Sonnet 5.5
- Claude Haiku 5.5 (thinking on only)

Tool-definition changes and system-prompt changes have counterparts built on the same idea of moving the edit out of the top-level request and into a later system message. Each of the three is gated independently. Claude Opus 4.8, for instance, accepts mid-conversation system messages but is absent from the `effort` list, so confirm support for the specific change and model.